Blank cells and zeros keep appearing in the "cap" column of a recruiting agency's team view, and the developer is unsure whether they are errors. The view also loads slowly because it asks about one Claude Enterprise member at a time.

The Spend Limits API accepts several members per call when reading effective limits, meaning the caps that apply to them. In the Python SDK:

```python
import anthropic

client = anthropic.Anthropic()

effective_limits = client.beta.organization.spend_limits.effective.list(
    user_ids=["user_01AbCdEfGh", "user_01JkLmNoPq"], limit=100
)
```

Each row returns `period_to_date_spend` and the cap as `amount`. The odd values are meaningful: `null` means unlimited, and `"0"` means included usage only. Label them that way in the view.

The call needs an Enterprise Admin API key with `read:spend_limits`. Claude Enterprise organizations can use it; Claude Platform (Claude Console) organizations cannot.